Every four minutes a timer in an international airport's information assistant sends a dummy request "to keep things fast," and another goes out at startup. Travellers, meanwhile, ask about gates and baggage several times a minute at all hours.

Both calls can be deleted. They are Claude API prompt cache pre-warms (`max_tokens: 0` requests that write the cache without generating output), and continuous traffic has no use for them. When requests arrive no further apart than the cache's TTL, its time to live, the first real request writes the cache and each later one hits it. A separate warm call is a pure extra write.

The timer is unnecessary too. Real requests that come more often than every 5 minutes keep the cache warm on their own. Scheduled re-warms are needed only when traffic has gaps longer than the TTL.